# Worked example: connecting a GitHub organization to Claude Tag

An administrator wants Claude to work on two repositories from a Claude Tag channel. The company's GitHub organization has an IP allow list, and Claude Tag sessions run in an Anthropic-hosted environment.

**Admitting the traffic.** Because the GitHub organization restricts access by source IP, the administrator opens Anthropic's list of outbound IP addresses while creating the rule and adds those addresses to the allow list.

**Limiting the reach.** For most connections, the allowed websites setting, the list of hosts a credential may be sent to, would scope Claude's access. GitHub is scoped by the repositories granted to the channel, so the administrator grants the two repositories. A teammate asks whether Claude is now unable to touch any other repository. The accurate answer has an exception: git may still be able to clone public repositories that weren't granted.

**Receiving activity.** The network team asks which endpoint should be opened to receive GitHub events. None is needed, since events from connected services like GitHub go directly to Anthropic and the company runs no inbound listener.

**A later move.** Months afterward, the company places its sessions behind a self-hosted Agent Proxy, and someone proposes removing Anthropic's addresses from the GitHub allow list. Requests the proxy forwards do come from the company's own network. GitHub traffic that the proxy relays is among the requests that still come from Anthropic's network, so the administrator confirms where each request originates before deleting anything.